# Absent, Zero and Null: Three States of a Request Field in the Anthropic Go SDK

A JSON request to the Claude API can leave a key out, send it with a zero such as `0`, or send it as `null`. The Anthropic Go SDK reaches each state differently, using the `omitzero` semantics of `encoding/json` from Go 1.24+. The types below are illustrative.

**Absent.** Most optional primitives have the type `param.Opt[T]`, and an untouched one is not serialized. Maps, slices, string enums such as `Model`, and structs other than `time.Time` also carry `omitzero`, so they disappear at their zero value even when they are required. Assigning an empty struct literal changes nothing: the field still counts as omitted. `param.IsOmitted(any)` confirms the presence of any `omitzero` field.

**Zero.** A required primitive (`int64`, `string`) or required `time.Time` is tagged `api:"required"` without `omitzero`, so its zero value is always transmitted. An optional primitive sends zero only when a constructor sets it, as `anthropic.Int(0)` does.

**Null.** The helper depends on the field's type: `param.Null[T]()` for a `param.Opt[T]` field, and `param.NullStruct[T]()` for a struct field of type `T`.

```go
p := anthropic.ExampleParams{
	ID:     "id_xxx",
	Name:   anthropic.String("..."),                  // sent
	Point:  anthropic.Point{X: 0, Y: anthropic.Int(1)}, // X sent as 0, Y as 1
	Origin: anthropic.Origin{},                       // absent
}

p.Name = param.Null[string]()       // null instead of a string
p.Point = param.NullStruct[Point]() // null instead of a struct

param.IsNull(p.Name)  // true
param.IsNull(p.Point) // true
```

In the first literal, `X` is required and `Y` is optional, yet both travel. `Origin` never does, although it was written out.